**Timeline: Advantage Solutions' Claude Enterprise rollout**

Advantage Solutions supplies retail services that link consumer packaged goods manufacturers with the retailers that sell their products. Anthropic's case study of the company describes these stages.

**Early 2026.** Advantage commissioned an enterprise AI diagnostic with Tenex, an AI transformation firm, and afterward began deploying Claude Enterprise.

**The pilot.** An executive-led pilot launched with 150 people.

**Spring.** Claude Cowork, which works with local files and completes tasks autonomously, became part of company communications. Advantage produced its first-ever shareholder letter, and CEO Dave Peacock closed it with a public AI diligence statement on Claude's role in refining it.

**At the time of the case study.** Advantage is scaling Claude Enterprise from the 150-person pilot to thousands of users across the company. The rollout has expanded through marketing, communications and other functions. Workforce operations is still the largest area of focus.

**Through the end of 2026.** The rollout is planned to continue for the remainder of the year.

**Intentions without a stated date.** Advantage intends to apply Claude to operational opportunities across the business. It is also looking past internal productivity. Chief AI Officer Bethany Miles said the company sees "a lot of potential," and she reported that its leadership team has been "really impressed with what Claude and Anthropic can do."